At most 3 per step, and none after `DIR/extra_q10.md` exists: those are the limits on the extra questions a judge can pose while drafting or refining a proof in `/math-proof:siege`, the multi-agent skill of the math-proof Claude Code plugin. Such a question is meant for a point the argument depends on and needs deep reasoning to settle. The judge saves it under the next free name of the form `DIR/extra_q{k}.md` and reports in its reply that it has done so.